The on-call Bundle and a channel's own Bundle are two Claude Tag Bundles exempt from the attachment limits of Claude Tag read-only mode. While the mode is on, people can attach, detach, and delete them wherever they're attached. The mode does refuse turning a Bundle into the on-call Bundle or turning it back into a normal one. The Claude Tag API is in beta and available only to Claude Enterprise organizations.